Skipping execution code entirely is possible for certain Claude API tools: Anthropic's infrastructure does the work and the developer sees the output directly. These are server tools, such as `code_execution` and `tool_search`. The hands-off behavior holds unless a parallel batch of calls pairs the server tool with a client tool, which is a tool like a custom `get_weather` function that the application itself runs.